Being connected is not the same as being gathered, and a wash-sale check reaches only the accounts whose holdings and transaction history Claude really collected. That leaves out a connected feed lacking cost basis or tax-lot detail, and a held-away account confirmed to exist but never supplied. For partial coverage, a bare "yes" in the memo won't do: the covered and uncovered accounts are named, and the memo's wash-sale line states the same scope. The window is 30 days on each side of the sale. All of this is specified in portfolio-rebalance-review, a skill in Anthropic's Claude for Financial Advisors plugin.